**I created a user profile in our Claude API organization and sent its ID on Claude Platform on AWS. Got a `400`. We own both accounts, so why?**

Owning both doesn't satisfy the check. A user profile, the `uprof_` record for one end customer, is held by an organization. Outside Microsoft Foundry, the ID check fails when the request and the user profile come from different organizations, and you get a `400` error of type `invalid_request_error`. Your setup, with one organization on the Claude API and another on Claude Platform on AWS, is that situation.

Ask your Anthropic account team to have one organization share its user profiles with the other. In your case, the Claude API organization that created the profile would share with the AWS one.